**Q: I run focus groups for a living and a colleague mentioned Quillit. Am I right that it's built for people like me, the ones trying to work out why consumers do what they do?**

A: Yes. Anthropic's case study on Quillit, Civicom's Claude-powered research product, says it serves qualitative market researchers seeking to understand the "why's" in business and consumer behavior. It describes those researchers' workflow as covering pre-research, respondent recruitment, data collection, analysis and reporting. Quillit aimed to streamline that entire process, from the first stage to the last, while maintaining high data privacy and security standards.